**Code review: the calculator tool round trip in the Anthropic Python SDK**

The code under review comes from the Claude Cookbook recipe "Using a calculator tool with Claude" (April 3, 2024), where `MODEL_NAME` is `claude-opus-4-1`, `tools` defines a `calculator` tool and `message` is Claude's first response.

```python
tool_use = next(block for block in message.content if block.type == "tool_use")
tool_result = process_tool_call(tool_use.name, tool_use.input)

response = client.messages.create(
    model=MODEL_NAME,
    max_tokens=4096,
    messages=[
        {"role": "user", "content": user_message},
        {"role": "assistant", "content": message.content},
        {"role": "user", "content": [
            {"type": "tool_result", "tool_use_id": tool_use.id, "content": tool_result}
        ]},
    ],
    tools=tools,
)
```

**Keep: selection by type.** In the recipe's output, a response that stopped for a tool call listed a `text` block ahead of the `tool_use` block. Filtering on `block.type == "tool_use"` finds the request, whereas taking the first block would return the text.

**Keep: the matching ID.** The `tool_result` block, which returns the tool's output to Claude, copies the request's `id` into `tool_use_id`. After receiving it in the recorded run, Claude answered in a single text block: "So 15910385 divided by 193053 equals 82.41459599177428."

**Change before production: `eval()`.** Execution happens in the application, not in Claude. `process_tool_call` passes the expression to the recipe's `calculate` function, which strips characters other than digits and operators and then evaluates it:

```python
expression = re.sub(r"[^0-9+\-*/().]", "", expression)
result = eval(expression)
return str(result)
```

For `15910385 / 193053` this produced the string `82.41459599177428`. The recipe states that calling `eval` this way is bad practice, included only to demonstrate the flow, and points to `ast.literal_eval` or a math parser as safer choices.